### External Storage in the Anthropic PHP SDK

External Storage joined the Admin API beta in version 1.13.0 of the Anthropic PHP SDK (anthropic-sdk-php), released on 2026-11-23. The release paired it with webhook events for two situations, external storage failure and external storage recovery. One further feature in 1.13.0 concerned a different part of the API: an error code was added to Message Batches creation.